Mei is a freelance developer adding a search feature to a bookshop's website with the help of AI agents. Once one agent has built the feature, she wonders whether a fresh agent should write the tests for it.

According to Anthropic's article "Building multi-agent systems: When and how to use them," the agent that handles a feature should also handle its tests, because it already possesses the necessary context. This follows from context-centric decomposition, which means dividing work along context boundaries and which the article describes as usually effective. Its rule for splitting is strict: work should only be split when context can be truly isolated.

So Mei keeps test-writing with the agent that built the search feature. Before handing any other piece to a second agent, she checks whether it could be done without what the first agent knows.